**I know the names of the consulting frameworks but can't apply them when the clock is running. Can Claude teach one using my case?**

It can. As a follow-up in your case practice conversation, ask Claude to walk you through a specific framework on the case you uploaded. Taking a profitability tree as the framework, you could write:

```
Walk me through how to use a profitability tree for this case. What should
I be calculating at each branch? Show me what insights I'm looking for at
each level.
```

The request covers both the calculations at every branch and the insights at every level. The aim is to learn the technique well enough to apply it effectively when you are being tested or under pressure.